`$client->beta->agents->archive()` archives a Claude Managed Agent through the PHP SDK. The call takes the agent's ID, and the object it returns includes `archivedAt`, a date recording when the agent was archived. Calling `->format(DateTimeInterface::ATOM)` on that property turns it into a printable string.

```php
$archived = $client->beta->agents->archive($agent->id);
echo "Archived at: {$archived->archivedAt->format(DateTimeInterface::ATOM)}\n";
```